A startup runs a recipe-planning app that calls the Claude API with an API key. A customer complains about an odd answer from last week, and the backend developer hopes that Anthropic's organization-level audit interface can return the exchange.

The Compliance API will not supply it. Its content endpoints (chats, messages, files) and its session transcript endpoints serve Claude Enterprise content only. Claude Console workloads, and Claude API workloads authenticated with an API key, show up in the Activity Feed as administrative and resource events, a record of who did what and when. Their prompt text and model responses are not exposed through the Compliance API.

A single exception exists: a flagged message that the Safety Cases API returns. Apart from that case, the recipe app cannot rely on the Compliance API to replay what a customer asked or what Claude answered.